Walking through all of a tunnel's certificates in the Claude API means repeating the List Tunnel Certificates request with a cursor, an opaque string returned by the previous call, until the response holds null in place of a cursor. The cursor arrives in `next_page` and is sent back in the `page` query parameter, shown below with the value stored in `$NEXT_PAGE`. As a research preview, the Tunnels API needs its beta header and can change with no deprecation period.

```bash
curl "https://api.anthropic.com/v1/tunnels/$TUNNEL_ID/certificates?page=$NEXT_PAGE" \
    -H 'anthropic-version: 2026-10-21' \
    -H 'anthropic-beta: mcp-tunnels-2026-06-22' \
    -H "Authorization: Bearer $ANTHROPIC_API_KEY"
```